**Wrong-format replies in permission relay**

A wrong-format reply is a remote answer to a Claude Code permission prompt that doesn't fit the `yes <id>` or `no <id>` pattern, for example `approve it`, or `yes` with no ID. The channel's inbound handler finds no regex match, so the text falls through to Claude as a normal message. No verdict is sent, and the local terminal dialog stays open. A channel is an MCP server that pushes events into the session; channels are in research preview, and Team and Enterprise organizations must explicitly enable them.